Finding out what hiring five engineers would do to the budget is the scenario that illustrates the expected flow of the Chief of Staff Agent in Anthropic's claude-cookbooks repository. The analysis is assigned to the Financial Analyst subagent, which gets the request "Analyze hiring impact" from the Task tool. That request follows two earlier moves by the Chief of Staff: expanding the user's slash command, and then delegating the financial analysis to the Task tool. What the user types to set this in motion is `/budget-impact hiring 5 engineers`.